An architecture diagram for a crop-planning assistant has one empty box, labeled "storage location for agent sessions." The assistant is built with Claude Managed Agents on Claude Platform on AWS, and the engineer drawing the diagram has been hunting for the setting that would fill the box.

The concept she needs is workspace geo, the Claude data residency setting for where data is stored at rest and where endpoint processing such as code execution happens. On Claude Platform on AWS it isn't configurable, which explains why the search turned up nothing. Managed Agents sessions on that platform run with an effective workspace geo of `"us"`, so the box can read "us". That is currently the only workspace geo available in any case.

Where model inference runs is controlled separately, through `inference_geo`, which Claude Platform on AWS does support on Claude 4.6 and later models.